**Q: I just installed the Commercial Counsel Plugin from Anthropic's claude-for-legal repo. Which skill should I run first?**

Run cold-start-interview. In the GitHub repository anthropics/claude-for-legal, the Commercial Counsel Plugin is named commercial-legal, and its cold-start-interview skill describes itself as "the only skill that should run on a fresh install." The skill interviews your commercial contracts team to learn how it practices, then writes what it learns into a team practice profile, a document describing how your team works. You start it with:

```
/commercial-legal:cold-start-interview
```